In retrieval augmented generation (RAG), retrieval happens at runtime, when a query is sent. Step one uses the input prompt to find relevant information in the knowledge base. Step two places that information in the context window, the text a language model can reference while generating, together with the original query. The model then uses it to guide its output. The model is not necessarily the party that retrieves the data, though it can be if it has tool use and a retrieval function.